A developer handed a finished eval and a developer starting from an empty folder need no separate standards. The first verifies the existing suite item by item before building anything on it. The second writes the runner, the grader and the case set so that each item is already met from the outset. In Claude API evaluation work, both of them are using the same eval health checklist.